**Q:** I've used the Messages API web search and web fetch server tools for a long time, passing `max_uses` and domain filters with each request. Can I paste those tool definitions into Claude Managed Agents?

**A:** Only partly. The names `allowed_domains` and `blocked_domains` carry over. Managed Agents caps each list at 64 entries, refuses paths on `web_fetch` domains, and has no `max_uses`, `citations` or `cache_control`, so remove those three. Placement changes too: you set the filters once on the agent, in the `configs` of `agent_toolset_20260401`, instead of on every request.

```json
{
  "type": "agent_toolset_20260401",
  "default_config": { "permission_policy": { "type": "auto" } },
  "configs": [
    { "type": "web_search", "name": "web_search", "enabled": true,
      "allowed_domains": ["arxiv.org"] }
  ]
}
```